**Q: My old Claude Code settings have an `outputStyle` line set to Explanatory. What am I supposed to use now?**

Install the Explanatory Output Style plugin from Anthropic's `anthropics/claude-plugins-official` repository. It replaces the deprecated "Explanatory" output style setting, which looked like this:

```json
{
  "outputStyle": "Explanatory"
}
```

According to the plugin's README, users who previously relied on that setting can now achieve the same behavior by installing the plugin instead. The plugin delivers the behavior through a SessionStart hook that injects its instructions into every session, and it requires no additional configuration after installation. The README also warns that the plugin's additional instructions and output incur a token cost.